Moving from days to hours is the time change that Runway reports for its customers' creative work. A team making a 30-second spot with AI previously worked across five or six tools: a language model for the script, an image model for keyframes, a video model for each shot, audio models for voice and music, and an editor. Runway says jobs that took such customer teams days across tools often come together in hours in Runway Agent, its creative agent that uses Claude as its reasoning layer.